The team behind a greenhouse controller talks to the Claude API by writing HTTP requests directly, with no SDK in between. They want Claude to check the forecast before suggesting when to open the vents, and something in their hand-built JSON is going wrong.

The practical step is to read the raw request and response bodies of the Messages API tool loop, meaning the exchange in which Claude calls a tool and the code returns a result. Reading the bodies is useful in two cases: when calling the Claude API without an SDK, and when debugging what the code sends.

For a single tool call there are four bodies to inspect. The first request defines the tool and asks the question. The first response contains the call. The second request repeats everything and adds the response's content and the tool's result. The second response contains the answer.